**Briefing: Anthropic's Claude Rearview Roadmap Review, November 2026**

**The event.** Anthropic scheduled a webinar titled "Claude Rearview Roadmap Review: November 2026" for November 19, 2026. It was set to run for one hour, from 1:00 to 2:00 PM PT (Pacific Time). Anthropic billed it as a live look back, led by its product team, at what had shipped, including what each change means for an organization's admins and for its users. The featured speaker was listed as Steph Soderborg of Product Strategy & Operations at Anthropic.

**The stated reason.** Anthropic's event page says that Claude ships every month across four areas: chat, Cowork, Claude Code and the Claude Platform. The page ties the webinar to that monthly pace. In Anthropic's words, "Your rollout plan depends on knowing what's changed and what matters the most," and "release notes can't tell you which changes matter for your org." The webinar was offered as a response to that gap between a record of releases and an organization's need to know which of them affect it.

**The announced format.** Two parts of the hour were specified in advance. One launch was to receive a full live demo, showing how it works end to end. The session was also to include 15 minutes of open Q&A, meaning time for questions from attendees and answers to them.